**Q: I'm new to operating Claude Code self-hosted runners. We set `--defer-shutdown-max-min 15`. What happens to someone who's in the middle of a turn when minute 15 arrives?**

Once the 15 minutes after the first stop signal are used up, the runner releases every session it still holds, whether idle or active. A mid-turn session isn't released instantly: the runner waits for the turn to end, plus up to 60 seconds more for that turn's background tasks. A released session resumes on a fresh runner when its user sends their next message.

That wait has a limit. A post-release grace, 75 seconds at defaults, starts at the same moment, and sessions still held when it ends are drained and requeued. The flag requires Claude Code v2.1.238 or later; self-hosted environments are in public beta on Team and Enterprise plans.